**Worked example: a frontend and a backend repository in one Managed Agents session (Go)**

A team wants one Claude Managed Agents session to work across two GitHub repositories, `org/frontend` and `org/backend`. A repository enters a session as a session resource, which is an entry in the `Resources` list passed at session creation. One session may mount several repositories, so both go in the same slice, each as an `OfGitHubRepository` entry with its own URL, mount path and token.

```go
resources := []anthropic.BetaSessionNewParamsResourceUnion{
    {
        OfGitHubRepository: &anthropic.BetaManagedAgentsGitHubRepositoryResourceParams{
            URL:                "https://github.com/org/frontend",
            MountPath:          anthropic.String("/workspace/frontend"),
            AuthorizationToken: "ghp_your_github_token",
        },
    },
    {
        OfGitHubRepository: &anthropic.BetaManagedAgentsGitHubRepositoryResourceParams{
            URL:                "https://github.com/org/backend",
            MountPath:          anthropic.String("/workspace/backend"),
            AuthorizationToken: "ghp_your_github_token",
        },
    },
}

session, err := client.Beta.Sessions.New(ctx, anthropic.BetaSessionNewParams{
    Agent:         anthropic.BetaSessionNewParamsAgentUnion{OfString: anthropic.String(agent.ID)},
    EnvironmentID: environment.ID,
    VaultIDs:      []string{vault.ID},
    AsyncTools: anthropic.BetaManagedAgentsSessionAsyncToolsParamsUnion{
        OfEnabled: &anthropic.BetaManagedAgentsSessionAsyncToolsEnabledParams{},
    },
    Resources: resources,
})
if err != nil {
    panic(err)
}
```

The `agent`, `environment` and `vault` values were created earlier. `URL` and `AuthorizationToken` are plain strings, and `MountPath` passes through `anthropic.String`.

Credentials appear in two places in this call. Each repository resource brings its own `AuthorizationToken`. The credential for the GitHub MCP server is separate: it sits in a vault, the Managed Agents store for MCP credentials, and reaches the session through `VaultIDs`. The agent's own declaration of that MCP server includes no auth.

Afterwards, the team can see what the session holds by calling `client.Beta.Sessions.Resources.List(ctx, session.ID, anthropic.BetaSessionResourceListParams{})`. The entries come back in the result's `Data` field, and each has an `ID`, read for instance as `listed.Data[0].ID`.